**Giving a refund agent as little to fill in as possible**

To keep an agent from paying out an unapproved refund, shrink what Claude supplies to one identifier and let code make the decision. The application takes that ID, searches for a matching approval, and answers with a result marked `status: "failed"` when there isn't one. Whatever Claude read in other tool output plays no part in the lookup's answer. An `issue_refund` tool built this way is the example of a guarded risky step for async tools (slow calls whose results arrive later) on the Claude Messages API.